**Calling the organization webhooks API with or without an SDK**

Endpoints for organization webhooks, in beta on the Claude API, are managed through the Admin API. The operations are the same whether you use raw HTTP or the Python SDK, but raw HTTP leaves the beta header to you.

**Routes.** The six requests use three paths:

- The collection, `/v1/organizations/webhooks`: `GET` to list, `POST` to create.
- One endpoint, `/v1/organizations/webhooks/{webhook_endpoint_id}`: `GET` to read it, `POST` to update it, `DELETE` to remove it.
- The secret, `/v1/organizations/webhooks/{webhook_endpoint_id}/regenerate_signing_secret`: `POST` to replace it.

**Header.** Your own HTTP client must attach `anthropic-beta: webhooks-2026-10-07` to all six. The SDK and the CLI attach it automatically.

**Paging.** A list response contains at most 20 endpoints unless `limit` asks for more, and 100 is the ceiling. Look at `has_more`: when it is `true`, copy `last_id` from the response into `after_id` on the next request. Your parser should also accept the result for an organization that has registered nothing:

```json
{
  "data": [],
  "has_more": false
}
```

**The SDK version.** With an Admin API key in `ANTHROPIC_API_KEY`, listing takes a few lines of Python:

```python
import anthropic

client = anthropic.Anthropic()

endpoints = client.beta.organization.webhooks.list()

for endpoint in endpoints:
    print(f"{endpoint.id}: {endpoint.url} ({endpoint.state})")
```

Each printed line gives an ID that starts with `wep_`, the delivery URL, and a state of `enabled` or `disabled`. If requests return a `404`, check whether your organization has organization webhooks turned on.